**Two of my keys are both personal keys, yet only one of them should read Claude usage reports, according to our admin. What makes the difference?**

Scope makes the difference. The Usage and Cost API, Anthropic's legacy usage and cost reporting API for Claude Console organizations, accepts a personal key or a service account key when that key is scoped to the organization. A key scoped to a single workspace doesn't work, and that includes workspace keys. If one of your personal keys is organization-scoped and the other is limited to one workspace, only the first qualifies.

An organization-scoped key also gains no extra rights from its scope. A personal key has the permissions of its user, and a service account key has the permissions of its service account.